The product launch is over, and Kofi, a communications manager, no longer needs the daily press roundup that Claude produced for three months. He wants it gone, though he plans to quote several of the older roundups in his wrap-up report.

The roundup is a scheduled task, a Claude feature on paid plans, and Kofi can delete it from the **Scheduled** page. He gets there through the left sidebar, under **Explore**, or at claude.ai/scheduled-task. The order of steps matters, because deleting a scheduled task may also remove the sessions it started, and those sessions hold his results. He should first review the past runs, save the roundups he wants to keep, and only then delete the task. If he needs more time to decide, he can pause the task instead.